**Case study: a quarterly-report agent on Claude Fable 5.1**

An analytics team built an agent that reads dashboard charts, hands data pulls to subagents, and writes a long report. A lead agent running Claude Fable 5.1 coordinates the work. The team's early runs exposed several issues, each with a matching pattern.

The charts came first. Answers about dense images missed detail, so the team gave the model tools to crop and zoom.

Long sessions were the second issue. The team used client-side compaction, in which the model summarizes the conversation, and those summaries lost constraints, decisions, and exact details. The team began telling the model what to preserve in them.

The lead agent also sat idle while its subagents ran, which the team addressed by letting it keep working in the meantime. On some runs a turn ended before the work was done, or the model asked permission for a section the user had already requested. Prompting it to finish the whole task was the response to both.

Effort, the setting that trades off intelligence, latency, and cost, took two decisions. For the final report the team tried `xhigh` and `max`, since Claude Fable 5.1's gains over Claude Fable 5 appear across effort levels and are largest at the higher ones. At those two levels the model can think for longer before writing a long deliverable, which can mean a long wait or hitting `max_tokens`, so the team left room for the output. For routine subagent steps it tested `medium`, where results roughly match Claude Fable 5 at lower cost. It stepped down to `medium` or `low` only where its evals showed that quality held.